**I'm writing a parser for the Bedrock List Memories response. Can I treat everything in `data` as a memory, and how is it sorted?**

Not always. In the Claude API beta on Amazon Bedrock, `data` is an array holding one page of results, and an item can be one of two things. It is either a `memory` object or, when the request set the `depth` query parameter, a `memory_prefix` rollup marker that groups memories lying deeper than the listed level. A parser used with `depth=1` needs to handle both kinds.

As for sorting, items are returned in a stable order that the server defines. The `data` field itself is marked optional in the response, so allow for that too.